**How many tools does the PicPay plugin on the Claude marketplace list, and what areas do they cover?**

PicPay's listing on the Claude marketplace names 17 tools. Going by their names, they cover account balance, statements, bill slips, cards and card invoices, investments, piggy banks, Pix and Open Finance. Cards and card invoices make up the largest group, with five tools. Four tools start with `open_finance_` and three start with `pix_`. The remaining five each address one area: `balance_account_get` for account balance, `statements_list` for statements, `bills_slips_list` for bill slips, `investments_list` for investments and `piggy_list` for piggy banks.